`browserFallback` is a field in Claude Desktop on 3P that lets a Microsoft Entra ID sign-in switch to the browser when the OS identity broker, the operating system's built-in Microsoft sign-in component, is missing, reports a fault, or can't use the configured `issuer`. It goes in the JSON object of `inferenceGatewayOidc` (LLM gateway) or `inferenceIdpOidc` (Amazon Bedrock), with `true` unquoted, and the sign-in flow stays set to `broker`. Versions before Claude Desktop 19.28495.1 ignore the field and use only the broker. This object shows only the relevant fields:

```json
{
  "issuer": "https://login.microsoftonline.com/TENANT_ID/v2.0",
  "browserFallback": true
}
```